**Q: I'm new to this. My plugin is live in Anthropic's directory and I want to replace it with a better version. Should I delist it and put the new one up?**

Leave it listed and update the published plugin. Merge your changes to the tracked branch, which is the GitHub branch the directory checks for new versions, and the directory picks up the commit and checks it. If your submission follows a tag, change the tag in **Tracked branch or tag** on the **Settings** tab of the developer portal. Raise `version` if your `plugin.json` sets it.

The listing keeps serving the last published version until a new one is published. Delisting is for removal: installed users stop getting updates, their copy may be removed, and relisting can be declined.